Yuki, a site reliability engineer, started a session in the background before lunch. Now she wants to get back into it and cannot remember the command, or which commands exist for managing such sessions.

Claude Code 2.1.251 made these easier to find in two ways. It added `attach`, `logs`, `stop`, `respawn`, and `rm` to the help output, so they are listed when she runs:

```bash
claude --help
```

It also changed the message that `--resume` gives for a background session that is still running. That message now names the exact command to use, in this form:

```bash
claude attach <id>
```

If Yuki tries `--resume` on her running background session, the message tells her which `claude attach <id>` command to run.